An "agentic enterprise, where AI agents work hand-in-hand with humans" is what every company is on its way to becoming, according to a statement made for the October 2025 launch of the Claude and Slack integration. The same statement claimed that the partnership with Anthropic, putting Claude into Slack and Slack context into Claude, speeds up that journey. The speaker was Slack's Chief Product Officer at Salesforce, Rob Seaman.